**When Claude Code doesn't use your skill on its own**

To see whether Claude selects a custom skill unprompted, start Claude Code and describe a task that falls within what the skill's `description` field in `SKILL.md` covers. Watch whether Claude uses the skill. If it doesn't, the description is the thing to revise. You can also run the skill yourself without waiting for Claude to choose it: type a slash followed by the skill's name, which for a skill called `my-skill` is `/my-skill`.